Consider an app that uses Sign in with Claude (beta) and stores separate tokens on a user's laptop and phone. A refresh on the laptop is rejected, and the app launches a new sign-in with offline access on its own to regain lasting access. That sign-in ends the tokens on the phone, though the user never chose to begin it. Leaving the start of the sign-in to the user is the correct way for such an app to handle `invalid_grant`.